`claude_in_xcode_enabled` is the update type that the Claude Compliance API uses for a change to the organization setting that lets members use Claude in Xcode. It is one of the objects that can appear in the `updates` array of a `ClaudeOrganizationSettingsUpdated` activity returned by `GET /v1/compliance/activities`. The optional `current_value` gives the state after the change and the optional `previous_value` the state before it; each is a boolean or null.

```json
{
  "type": "claude_in_xcode_enabled",
  "current_value": true,
  "previous_value": false
}
```